**Two Google Cloud offerings, two AWS offerings**

Similar platform names hide a difference in how a Claude refusal's token is scoped. On Claude Models on Google Cloud (Google managed) and on Amazon Bedrock, bedrock-runtime included, the token is tied to the identity of the caller, because workspaces don't exist there. That note is specific to those platforms. Claude Models on Google Cloud (Anthropic managed), Claude Platform on AWS, Microsoft Foundry and the Claude API also offer the feature, which is the fallback credit beta, `fallback-credit-2026-07-01`.